A high school civics teacher builds current-events worksheets with Claude Fable 5. For a unit on a vote held in April 2026, she asks for a summary of the outcome and gets a reply that does not agree with the newspaper on her desk.

What she has run into is the knowledge cutoff, the date at which a Claude model's training data ends. Claude Fable 5 was trained on data up until January 2026. It may not be aware of events after that date, and its information about them may not be accurate, which covers an April 2026 vote. The full model name matters here, because Claude Fable 5.1 and Claude Fable 5.2 were trained on data up until June 2026. While working with Claude Fable 5, she should take facts about anything later than January 2026 from the newspaper or another current report.